The GitHub CLI won't start without a token, yet the self-hosted Agent Proxy for Claude Code (public beta) strips a session's `Authorization` header on requests to github.com and its subdomains. A dummy value in the runner's environment satisfies the CLI:

```
GH_TOKEN=unused
```

With that variable set, the CLI installed in the runner image, and a saved **Bearer** credential for `api.github.com` on a runner without Anthropic-managed git, Claude can run `gh api`.